The content-strategy skill in Anthropic's Small Business plugin notes that "what's selling" has several possible meanings: revenue, margin, velocity, customer lifetime value or retention. Different metrics tell different stories, and choosing the wrong one prioritizes products that look good once but don't deliver repeat customers. The skill therefore tells Claude not to assume that "top seller" means highest revenue. Claude should ask the owner how they measure success, then rank products by that chosen metric or combine multiple metrics for balance.